**I'm joining a clinic next term that uses Anthropic's legal-clinic plugin. How will I find the notes the previous student left on my cases?**

They should come to you during your `/ramp` run, the onboarding skill in the claude-for-legal repository. After review, the memos that `/semester-handoff` produced are stored one per case at this path:

```
~/.claude/plugins/config/claude-for-legal/legal-clinic/handoffs/[semester]/[case_id].md
```

At the start of the next semester, `/ramp` reads the folder for the most recent semester, `handoffs/[most-recent-semester]/`, and surfaces the per-case memos for the cases that each new student is taking on. You read your memos as part of that run.